**Adding a local MCP server to Claude by drag and drop**

To get a packaged local MCP server running in the Claude desktop app, drop its `.mcpb` file onto the right page, look over the preview that opens, choose **Install**, and confirm. It is then listed on that page. The page is **Extensions**, reached from an **Extensions** row in the **Settings** menu when one exists, and otherwise through **Settings > Desktop app** and the **Manage** control beside **Extensions**. A claude.ai sign-in is needed, and your organization may restrict or switch off these desktop extensions.